**All I saved was the session ID. Now the GitHub token for the repo mounted in that Managed Agents session needs replacing, so where do I find the ID to update?**

List the session's resources and read the ID from there. With the Claude Managed Agents Ruby SDK (beta namespace), rotation on an existing session takes two calls:

```ruby
listed = client.beta.sessions.resources.list(session.id)
repo_resource_id = listed.data.first.id

client.beta.sessions.resources.update(
  repo_resource_id,
  session_id: session.id,
  authorization_token: "ghp_your_new_github_token"
)
```

For `update`, the resource ID is positional, while `session_id:` and `authorization_token:` are keywords. Using `listed.data.first` works when the repository is the first entry. If the session has several resources, choose the entry for the repository whose token you're rotating.